Kwame returns to his desk and finds every check green and every reviewer comment answered on his pull request, yet the change still isn't in the main branch. He had left Claude Code working on it after typing `/ship`, and he wonders whether something got stuck at the last step.

Nothing is stuck. A watch, which is Claude's ongoing work on a pull request after `/ship`'s review or after `/steward`, helps get the change ready to merge, and the merge itself belongs to Kwame. When checks pass and comments are answered, Claude can say so in the session, so that is the place to look for word that it's ready.

He then merges the pull request himself. Whether it can go through depends on his own permissions and on the repository's branch rules, which still apply after Claude reports that the work is done.